`client.beta.files.download` fetches a Claude Managed Agents session's output file by its ID in the TypeScript SDK. The beta method resolves to a response whose `arrayBuffer()` yields the bytes. Wrap those bytes with `Buffer.from` and write them to disk using `fs.writeFileSync`. Below, `f` is a downloadable entry from `client.beta.files.list` and `outDir` is an existing local directory.

```typescript
import fs from "fs";

const resp = await client.beta.files.download(f.id);
const buffer = Buffer.from(await resp.arrayBuffer());
fs.writeFileSync(`${outDir}/${f.id}`, buffer);
```